To ask Claude something that it may answer by calling a tool, send the question and the tool definition together. The question goes in `messages` under the `user` role, the definition goes in `tools`, and `model` and `max_tokens` sit beside them at the top level. That body is the opening request of a Messages API tool loop.

```json
{
  "model": "claude-opus-5-6",
  "max_tokens": 4096,
  "tools": [
    {
      "name": "get_weather",
      "description": "Get the weather forecast for a city.",
      "input_schema": {
        "type": "object",
        "properties": { "city": { "type": "string" } },
        "required": ["city"]
      }
    }
  ],
  "messages": [{ "role": "user", "content": "What should I pack for Lands End today?" }]
}
```